**Authentication for List Federation Rules**

`GET /v1/organizations/federation_rules`, the beta List Federation Rules endpoint of the Claude API, requires an OAuth access token that has the `org:admin` scope. There are two ways to get such a token. One is to log in with this command:

```bash
ant auth login --scope org:admin
```

The other is to obtain it from a workload identity federation (WIF) rule. Admin API keys are not accepted by this endpoint.